**Q: First time running the computer-use-best-practices agent from Anthropic's claude-quickstarts, and my terminal is full of gray, cyan and yellow text. What am I looking at?**

You are watching the agent loop live. The model's response streams to the terminal as it is produced: thinking appears in dim gray, assistant text in normal weight, and every tool call as a cyan line with a right arrow. The loop then executes that tool against your real machine, which can mean taking a screenshot, moving the mouse, typing or launching an app, and prints the result as a yellow line with a left arrow. A call and its result look like this:

```
→ computer({"action": "screenshot"})
← computer: [image 105KB]
```

Because those actions are real, the README says to run the agent inside a disposable macOS VM.